Used to wildcards from other tools, a school district's web administrator drafts `/api/*` to cover every route at once, along with `/api/café-menu` and `/api/search?term=fall`. She is deciding which routes Claude may call from Slack on the host that also issues the district's tokens.

These entries are meant for **Allowed API paths** in an authorization server connection, part of Claude Tag's federated agent access, and none does what she expects. The `*` character isn't a wildcard there and matches only a literal `*`. A path also can't contain spaces, non-English letters, `..`, `//`, a part ending with a dot, or any of `%`, `?`, `#`, `;`, `@`, `+`, or a backslash (current behavior, may change).

The `é` rules out her second entry and the `?` rules out the third. She writes plain paths such as `/api/search` instead.